`secret_store.token_file` (`CMA_SECRET_STORE__TOKEN_FILE`) is one of three ways that a self-hosted Claude Managed Agents server logs in to HashiCorp Vault under `secret_store.type: hashicorp_vault`. It's the path of a file with a Vault token that another process, such as Vault Agent, keeps current. The other methods are `kubernetes` and `approle`, and you must set exactly one of the three.

```yaml
secret_store:
  type: hashicorp_vault
  prefix: cma/
  address: https://vault.example.com
  token_file: /run/vault/token
```